A freelance developer named Tomasz is adding an "enter the call" button to a Mac app for a book club. He has all the pieces but is unsure what order they belong in.

The Zoom plugin in Anthropic's knowledge-work-plugins repository lays out the order in its macOS Meeting SDK join pattern, the flow for an attendee. There are four steps:

1. Get a short-lived signature from the backend.
2. Initialize and authenticate the SDK, and verify the callback result.
3. Join with the meeting number and passcode.
4. Register the required meeting delegates before user interaction.

Delegates are the parts of the app that receive the SDK's callbacks. Under this order, Tomasz's app checks the result of authentication before it tries to join, and its delegates are in place before a member starts clicking around in the meeting.